**`incomplete` on `content_block_stop`**

`incomplete` is a field of the `content_block_stop` event in Claude API streams that use the Resumable Messages beta. It is `true` when the block is incomplete, and that block must be left out of `content`.

```sse
event: content_block_stop
data: {"type": "content_block_stop", "index": 1, "incomplete": true}
```

A stream does not fill `incomplete_content`, the list that shows an unfinished block. The SDK's streaming helpers, however, move an incomplete block from `content` to `incomplete_content`.